A nonprofit's volunteer coordinator has her Notion integration secret ready and is about to let Claude read the shift schedules. She wonders whether the secret alone is the whole job, or whether Claude also needs instructions for talking to Notion.

In Claude Tag, the Notion connector is meant to be paired with the Notion plugin from Anthropic's plugin marketplace. The connector carries Claude's credential and calls Notion's HTTP API, and the plugin is what lets Claude know how to call that API. She can get the plugin in one of two ways. If the connect form at **Organization settings > Claude Tag > Claude's connectors** offers to include the Notion plugin, she leaves that box selected. If it makes no such offer, she adds the plugin on the **Skills and plugins** tab.